**Q: I have five skills, each in its own directory with a `SKILL.md`. My understanding is that I can give Managed Agents on Amazon Bedrock the parent folder as one sandbox skill entry and all five count. Correct?**

Correct, provided the parent folder has no `SKILL.md` file of its own and the five directories are its direct subfolders. A sandbox skill in Claude Managed Agents on Amazon Bedrock is a folder of skills for the session's sandbox, and the rule for reading it has two cases. If the folder holds a `SKILL.md` file, the folder is one skill. Otherwise, each direct subfolder that holds a `SKILL.md` file is a skill. A `SKILL.md` placed in your parent folder would therefore make that folder a single skill.